**`~/.claude/settings.json` on the runner host**

`~/.claude/settings.json` on a Claude Code self-hosted runner host is seeded into every session, so a hook or permission rule placed there applies whichever directory the session starts in. Write `Read` and `Edit` rule paths in this file as `//` absolute or `~/` home-relative patterns. Other patterns anchor at the settings source or the current directory. The runner snapshots `~/.claude/` once at startup, so edits take effect after a restart. Self-hosted environments are in public beta on Team and Enterprise plans.